To see fewer "server overloaded" errors from the Claude API, even when traffic is at its peak, an organization holding an existing capacity commitment can have its requests placed ahead of every other request. The service tier that provides this precedence is Priority Tier. It helps keep such errors to a minimum, but it is part of the legacy service tiers feature, and new commitments can't be purchased.